A message arrives from the payment provider of Lucía's online bookshop. It wants to know where a recent deposit came from, why she paid a company she had never paid before, and what paperwork backs it up.

For a request like this, the Orla Finance Ai Recipes plugin on the Claude marketplace offers the skill orla-recipe-bank-request-reply. It answers a bank's or payment provider's request for information about business account activity. The subjects it covers include source of funds, the purpose of a payment, a new beneficiary and supporting documents, which match what Lucía was asked. Like the plugin's other skills, it works on a file she attaches, or on live books with the Orla plugin connected. The plugin's listing says that no skill sends anything without the user's yes, so the reply goes out only if Lucía approves.